**Marketplace directory layout for Claude Code**

The marketplace directory in the `my-marketplace` example holds a `.claude-plugin/` folder, where `marketplace.json` (the plugin catalog) will be saved, and a `plugins/` folder for the plugins themselves. Run these shell commands from the directory in which `my-marketplace/` should be created:

```bash
mkdir -p my-marketplace/.claude-plugin my-marketplace/plugins
cp -r my-first-plugin my-marketplace/plugins/
```

The first command creates both folders, and the second copies the Claude Code plugin `my-first-plugin` under `plugins/`. For a plugin of your own, substitute its directory.